A courier firm created its private link in a workspace called Dispatch, yet the developer of the parcel-rerouting agent usually works in another one and cannot find the link among the server choices.

MCP tunnels, a Claude Platform research preview that routes traffic to MCP servers in a private network, are workspace-scoped. The workspace has to be chosen first: on the Claude Console's Sessions page, select Dispatch in the sidebar's workspace picker, then click **Create session** and select **Create new agent** for the Claude Managed Agents session.

Under **MCP servers**, click **MCP server**, open **Select a server** on the new card, and pick the tunnel at the top of the list. Two conditions decide what is listed: the tunnel belongs to the selected workspace, and it has an active CA certificate. A tunnel still missing in Dispatch needs a certificate registered.